**Sheet music arrives ten turns later**

A music-practice app on the Claude Messages API transcribes recordings with an async tool while the student keeps chatting. The developer relies on prompt caching and worries that each transcription, arriving late, will force the long conversation to be reprocessed.

Prompt caching is supported with async tools. A late result, delivered after the conversation has moved on, goes at the end of `messages`, so it usually changes nothing that is already cached.

Two situations are exceptions. After an empty response, or a response that the app leaves out of the conversation, a late result can invalidate the cache from the previous result on. And a late result placed right after a response that ends at a `compaction` block can invalidate the cache from the call's latest result before the block on. When cache hits drop, the developer checks the logs for these two patterns.